**Choosing how a Claude Code hook does its work**

Hooks are handlers that Claude Code runs at set points in its lifecycle, and what you need one to do decides which kind you declare. To run a script or shell one-liner, the usual case, set `"type": "command"`. Sending the event data to a URL by POST calls for `"type": "http"`. If a configured MCP server has the tool you want called, use `"type": "mcp_tool"`. A one-turn judgment by an LLM is `"type": "prompt"`. Verification that spans several turns and needs tools is `"type": "agent"`, an experimental option whose behavior may change.